**I'd like Claude Code's auto memory stored in a folder I pick. Which setting does that, and can it go in the project's settings?**

Set `autoMemoryDirectory` in `settings.json` to an absolute path or one starting with `~/`:

```json
{
  "autoMemoryDirectory": "~/my-custom-memory-dir"
}
```

Claude Code reads it from any settings scope: user, project, local, policy, or `--settings`. Project files carry conditions. In a project's `.claude/settings.json` or `.claude/settings.local.json`, the value is honored under the same workspace trust rule as hooks in settings files. Also, while `permissions.blockReadsOutsideWorkingDirectories` is on, Claude Code doesn't load auto memory from a directory that a repository-supplied settings file chooses, wherever that directory sits.